Priya runs IT for an architecture firm. A partner mentions that Claude is now hooked up to the firm's Google Drive, and Priya wants to know when that was switched on and which folder it points at, without asking around the office.

The activity feed of the Claude Compliance API logs this moment as `claude_gdrive_integration_created`, an entry recorded when a Google Drive integration is enabled for the organization. She filters for it:

```
GET /v1/compliance/activities?activity_types[]=claude_gdrive_integration_created
```

Every matching entry has an `integration_id`, a tagged ID such as `"claude_sync_source_01HX..."`. The connected Drive folder appears in `folder_id`, but only when it is known, so the field can be absent or null. An optional `attestations` array of objects may also be present. The `actor` and optional `created_at` fields tell her who enabled it and when.